**Reaching modelcontextprotocol.io from a Claude Code cloud session**

*Q: I assumed the default allowlist in Claude Code cloud environments was only npm, PyPI and the like. Do I have to add the MCP site myself?*

You don't. The allowlist covers more than package registries, and it has a Model Context Protocol category with one wildcard entry, `*.modelcontextprotocol.io`. A cloud session can reach it when the environment is set to **Limited** network access and **Allow package managers** is checked. A new environment starts out that way, so no change is needed unless someone altered those settings.

Organizations that have the unified HIPAA configuration applied are a separate case. Their reachable domains are documented on their own, and the default list shouldn't be assumed to describe them.